`safeguards_storage` and `transcripts_storage` call for different responses when the Admin API's External Storage attach request fails the `already_registered` check for an Amazon S3 bucket (customer-owned storage, Enterprise Frontier Safeguards beta). For `safeguards_storage`, apply the activation fix: if another organization used the AWS account, confirm this bucket's setup file was deployed and retry, and otherwise, or if it still fails, register a new bucket name with its own key and roles. For `transcripts_storage`, contact your Anthropic account team. With fixed role names, the failure can also mean another organization has used this AWS account.